A logistics startup whose stack lives on AWS wants to inspect what each individual agent does in a multi-agent route planner. The engineers are looking for a switch to enable per-agent views, and wondering whether their cloud or model choice rules it out.

The feature is session threads in Claude Managed Agents: in a multiagent session, each agent works in its own thread, whose events you can list or stream. No switch exists to find, because session threads are always on in Managed Agents. They are in beta on every model, and requests require the beta header `managed-agents-2026-04-01`.

Four platforms offer them, each in beta: the Claude API, Amazon Bedrock, Claude Platform on AWS, and Claude Models on Google Cloud (Anthropic managed). The startup can use either Amazon Bedrock or Claude Platform on AWS.